`includeContext` is an optional parameter of the Model Context Protocol (MCP) `sampling/createMessage` request, by which a server asks the client to sample an LLM. It requests that context from one or more MCP servers, including the caller, be attached to the prompt. The accepted values are `"none"`, `"thisServer"` and `"allServers"`, and `"none"` is the default. The client MAY ignore the request. The latter two values are deprecated (SEP-2596), and sampling itself is deprecated as of version 2026-07-28 (SEP-2577).

```ts
includeContext?: "none" | "thisServer" | "allServers";
```